**Success criteria in a Claude skill**

Success criteria tell Claude what a good output looks like. Anthropic's guide to creating Skills, the custom instructions kept in a SKILL.md file, recommends defining these criteria and including them in the skill's instructions so that Claude can self-check. Its example is a skill for financial reports, where the author specifies required sections, formatting standards, validation checks and quality thresholds.